A person who plans to sign up for Claude with a Google Voice number or a landline will need a different number. The same applies to VoIP numbers, numbers generated through apps, and other numbers unable to receive text messages. Numbers from outside Claude's supported locations are also not accepted at this time. These are the limitations of phone verification for Claude accounts.